A finance systems administrator has been asked to set up Claude's accounting tools on a colleague's laptop before the December close. She has a terminal open and needs the exact steps.

Anthropic's Finance & Accounting plugin installs with two commands, run in this order:

```bash
claude plugin marketplace add anthropics/knowledge-work-plugins
claude plugin install finance@knowledge-work-plugins
```

The first command adds the plugin marketplace from Anthropic's GitHub repository anthropics/knowledge-work-plugins. The second installs the plugin, identified as `finance@knowledge-work-plugins`, from that marketplace. The plugin's name in the command is the short word `finance`, not its full title. The plugin is primarily designed for Cowork, Anthropic's agentic desktop application, and it also works in Claude Code.